Claude Tag, the AI agent Carvana deployed in Slack, changed how often people at the online car retailer report problems. Anthropic's case study notes that people filed issues before Claude Tag too, but raised far more of them after its adoption. The stated reason is that they knew Claude Tag would pick each issue up and carry it toward a fix.